**Q: Where do standing instructions, like the tone Claude should keep, go in a Go request? So far I've only used the `Messages` slice.**

Those instructions are a system prompt, and the Anthropic Go SDK has a dedicated field for it: `System` on `anthropic.MessageNewParams`. The field takes a slice of text blocks, `[]anthropic.TextBlockParam`, with your instruction in a block's `Text` field.

```go
message, err := client.Messages.New(context.TODO(), anthropic.MessageNewParams{
	Model:     anthropic.ModelClaudeOpus5_6,
	MaxTokens: 1024,
	System: []anthropic.TextBlockParam{
		{Text: "Be very serious at all times."},
	},
	Messages: messages,
})
if err != nil {
	panic(err)
}
```

`Messages` still carries the conversation turns. Even a one-line system prompt is written as a slice with a single element.